Does the core answer appear within the first 150 words? Are sources cited? Is the paragraph structure right? These are among the dozens of checks that each piece of content is scored against before publication on the AirOps platform, which serves marketing teams seeking visibility in AI search. The checks shaped what AirOps required of a model: writing to the standards was only half of the need, since the model also had to grade content against those same standards before it went out.